`bundle_limit_exceeded` is the Claude Tag API error for an organization that has 400 or more bundles. A bundle collects what Claude needs, such as credentials and domain entries, and attaches to a Slack channel. To clear the error, delete a bundle in claude.ai, since that is where bundles are deleted. The API, which is in beta for organizations on a Claude Enterprise plan, can detach a bundle from a channel, but deleting the bundle itself is done in claude.ai.